**What to do when Claude Code freezes during an operation**

A Claude Code session that hangs in the middle of an operation is handled in two stages. The user begins by cancelling the running operation with `Ctrl+C`. Closing the terminal and restarting comes second and is meant for the case in which there is still no response. This order is given by the Claude Code Troubleshooting Guide, kept as `troubleshooting.md` in Anthropic's `claude-code-monitoring-guide` repository on GitHub.